**Q: Any length or character limits on the id for a per-command network list in srt?**

Yes. In Anthropic Sandbox Runtime (srt), only the first 100 characters of the id take part, as with every attribution key (the string that ties activity to an invocation). Anything past that point does not help distinguish one id from another. At the short end, `registerCommandNetworkLists` throws on a `commandId` under 22 characters.

Ids should also be ASCII. The id reaches the proxy in the proxy username, which holds 255 bytes. A list registered under a non-ASCII id whose encoded form does not fit in that username registers but never applies.